Conversation replay means storing a Messages API conversation and sending it again later. With Claude Haiku 5.5, a replay that goes through an account other than the producing one, and not linked to it, loses the reasoning in the conversation's thinking blocks (the content blocks that hold the model's reasoning). The Claude API drops those blocks and the request succeeds without them. A service that serves several customers from one conversation store is an example of affected code. The fix is to send each stored conversation through the account that produced it.